After updating a Slack channel, a developer at a language-learning app logs the response and gets worried. The workspace-wide instructions that Claude has followed for months appear nowhere in it, and he suspects that his request erased them.

His Python call used the Claude Tag API, the beta API that lets Claude Enterprise organizations change Claude's Slack settings with an Enterprise Admin API key:

```python
client = anthropic.Anthropic()

channel = client.beta.organization.claude_tag.slack_channels.update(
    "slch_011CZkZmRt4vNq8sHbYw2KdX",
    settings={"enabled": False},
)
```

Nothing was erased. The response is the channel, holding the settings that the channel itself stores. Values that it inherits from its workspace or from the organization's Slack defaults are not included. So `channel.settings.enabled` reflects the value he just stored, while the workspace's instructions are absent because they live on the workspace. His log shows what the channel stores, which is only part of what applies there.